**My manager asked me in plain English what Claude can actually read once we switch on the local Microsoft 365 connector in Claude Desktop with default settings. What do I tell her?**

With the standard read scopes, which the connector requests when its `managedMcpServers` entry has no `scope` field, Claude can read:

- The signed-in user's profile (`User.Read`).
- Mail in the user's mailbox and shared mailboxes (`Mail.Read`, `Mail.Read.Shared`).
- Events in the user's and shared calendars, and it can find meeting times (`Calendars.Read`, `Calendars.Read.Shared`).
- OneDrive and SharePoint files that the user can access (`Files.Read.All`).
- SharePoint site content that the user can access (`Sites.Read.All`).
- Teams chat messages that the user can access (`Chat.Read`).
- The user's online meetings (`OnlineMeetings.Read`).

The remaining scope, `offline_access`, refreshes tokens so that the user isn't prompted again.